**"Updates to our Privacy Policy" in the Anthropic Privacy Center**

"Updates to our Privacy Policy" is an article in the Anthropic Privacy Center that summarizes changes to Anthropic's Privacy Policy. Anthropic regularly reviews and updates the policy as its products evolve, and the article groups the changes by effective date, with entries running from December 17, 2024 to January 12, 2026. The previous version of the policy itself opens from the Previous Version link at the top of the Privacy Policy page.